Twenty pictures per conversation is a fixed ceiling in an interior-design app on Sonnet 5.5, and customers upload room photos in plain user turns. The app drops the oldest photo whenever a new one exceeds the ceiling, so past twenty every upload rewrites history.

Sonnet 5.5 has preserved thinking, meaning the Claude API checks `thinking` blocks against the earlier messages, and each removal is an edit. Downscaling at ingestion, or returning images inside a `tool_result`, is preferable. If a client-side cap is unavoidable, make what it strips a deterministic function of the append-only history, and strip down to the cap minus a headroom. With a headroom of five, the app cuts to fifteen photos and crosses the cap once every several uploads instead of on every request. Each crossing is still an edit that costs the reasoning after it.